A command-line tool for beekeepers estimates winter feed, and its author wants the terminal to show Claude's working first and the recommendation second. Her first attempt read `->text` from `content[0]` and threw an error.

With extended thinking, the Anthropic PHP SDK returns thinking blocks ahead of the text block, so the code has to check each block's type:

```php
use Anthropic\Messages\ThinkingBlock;

$message = $client->messages->create(
    model: 'claude-opus-5-6',
    maxTokens: 16000,
    thinking: ['type' => 'adaptive', 'display' => 'summarized'],
    messages: [['role' => 'user', 'content' => $hiveNotes]],
);

foreach ($message->content as $block) {
    if ($block instanceof ThinkingBlock) {
        echo $block->thinking;
    } elseif ($block->type === 'text') {
        echo $block->text;
    }
}
```

Testing `$block->type === 'thinking'` works too, but `instanceof` narrows the type for the PHPStan analyzer. On Claude Opus 5.6 the thinking text is empty unless `'display' => 'summarized'` is sent.